The tool search tool is the Claude Platform feature under which both `defer_loading` and searching for tools are documented. It is a reference point during a preserved-thinking migration, because on models such as Claude Mythos 5.1 the `signature` of a `thinking` block records the set of `tools` in the conversation that produced it. Tool search is distinct from mid-conversation system messages and tool changes, the feature that covers `tool_addition` and `tool_removal`.